A support lead named Marco asks Claude Desktop to find where his colleagues discussed a printer outage in Teams. Claude can show him his conversations, but the keyword search comes back with an error.

The local Microsoft 365 connector has several Teams read tools, and their scope (permission) needs differ:

- `chat_message_search` searches 1:1 chats, group chats, and channels. It needs `ChannelMessage.Read.All` as well as `Chat.Read`.
- `teams_list_chats` lists the user's chats and their members, to find a chat to read or post in.
- `teams_list_teams` and `teams_list_channels` list the user's teams and a team's channels. They need `Team.ReadBasic.All` and `Channel.ReadBasic.All`.
- `teams_list_channel_messages` lists a channel's messages or the replies in one conversation. It needs `ChannelMessage.Read.All`.

Marco's search fails because `ChannelMessage.Read.All` is outside the standard read set. An administrator grants tenant-admin consent in Microsoft Entra first, then lists it in the entry's `scope` field alongside the standard scopes to keep.